**A worked example for reasoning mid-task and across turns**

Looking for a sample in which a Claude agent reasons after one tool call and before the next, and still has that reasoning when the following turn begins? Anthropic demonstrates both behaviors together with an inventory agent, kept small. The agent's reasoning takes place between its tool calls and is retained from turn to turn. On Claude Platform this sample belongs to the thinking examples, under the title "Build an agent that thinks across tool calls."